**Q: Stagehand for Claude Code only runs in the cloud, right? I assumed I couldn't use the Chrome on my own laptop.**

It isn't cloud-only. The Stagehand plugin, which lets Claude Code control a web browser through natural language, supports two kinds of session: local Chrome and remote browser sessions. The plugin is powered by Browserbase, and remote mode runs through Browserbase. You can therefore work with local Chrome, and remote mode is available for sites with bot detection, rate limiting or geo-restrictions. Remote sessions need to be enabled first by setting the `BROWSERBASE_API_KEY` and `BROWSERBASE_PROJECT_ID` environment variables.